**Project plan: from finished prompt to testable Claude support agent**

Once the prompt text for a customer support agent exists, three milestones turn it into something that can be evaluated. The plan follows Anthropic's car insurance example, which uses the Anthropic Python SDK on Python 3.10 or later, an `ANTHROPIC_API_KEY` environment variable and these packages:

```bash
pip install anthropic streamlit python-dotenv
```

**Milestone 1: list the tools.** Through client-side tool use, where the application executes the tools that Claude requests, Claude can act and retrieve information dynamically. The work opens with a list of the external tools or APIs the prompt should use. For the insurance agent that list has one item, a quote calculator.

**Milestone 2: fill in `config.py`.** This module gains three things: `MODEL = "claude-opus-5-6"`, a `TOOLS` list containing the tool definitions, and a stub function `get_quote(make, model, year, mileage, driver_age)`. The stub waits one second and returns a fixed monthly premium of 100 USD, so no live endpoint or database is needed yet.

**Milestone 3: build the application.** A `ChatBot` class in `chatbot.py` encapsulates all SDK interaction:

```python
from anthropic import Anthropic
from dotenv import load_dotenv

load_dotenv()

class ChatBot:
    def __init__(self, session_state):
        self.anthropic = Anthropic()
        self.session_state = session_state
```

Two main methods complete it. `generate_message` calls the API, and `process_user_input` handles each message the customer sends, recording the conversation in `session_state.messages`. Streamlit supplies the user interface.

**Reason for building this early.** How well a prompt performs is difficult to know without deploying it in a test production setting and running evaluations. The small Streamlit application provides a deployment to evaluate.